**CI went red on type checking only, right after a minor update to the Claude Python SDK. All runtime tests pass. Is that allowed?**

Yes. The Anthropic Python SDK generally follows SemVer, but it reserves the right to release backward-incompatible changes to static types in a minor version. Static types are the annotations that a type checker reads without executing your program. The allowance has a condition: the change must affect only the types and must not break runtime behavior. Your situation, with checker errors and passing tests, fits that description. Update your own annotations to match the new types. To record which `anthropic` release CI was using when the errors appeared, log it:

```python
import anthropic

print(anthropic.__version__)
```